A run in the Python Agent SDK (`claude-agent-sdk`) can finish with a result message that reports an error, such as reaching the turn limit or receiving an API error. When the Claude Code process exits for that reason, the exception raised is `ResultError`. Version 0.2.140 of the Python Agent SDK is the minimum for this exception.

```python
class ResultError(ProcessError):
    ...  # requires Python Agent SDK 0.2.140 or later
```